**`agents` and `hooks` (Claude Agent SDK)**

`agents` and `hooks` are two Claude Agent SDK options whose names are identical in the TypeScript `Options` object and the Python `ClaudeAgentOptions`. The `agents` option holds subagent definitions. The `hooks` option holds callbacks, which run at lifecycle points. Both are optional fields, and both go into the options object that you pass when starting a session.